**Why the shipped path checks miss a browser in another container**

A browser in a separate container, at a DevTools URL, or on a hosted service reads and writes files on a filesystem of its own. A check that inspects paths where the Claude SDK process runs is looking at a different filesystem and gives such a browser no protection. That limit applies to the file policy shipped with the beta browser toolset, named `BetaLocalFilePolicy` in the Python SDK and `BetaNodeFilePolicy` in the TypeScript SDK.